A 700k-word collection of text would fit within 1M tokens on Claude models older than Claude Opus 4.7, where a million tokens covers about 750k words. By the rough estimates, the same collection exceeds 1M tokens on the current tokenizer, which holds roughly 555k words or 2.5M Unicode characters per million tokens. That current tokenizer made its debut with Claude Opus 4.7.